A customer-support platform shares one PostgreSQL instance among several services, and connections are scarce. Before adding a third self-hosted Claude Managed Agents server, a developer needs to estimate how many the servers' pools could open.

The number to use is `store.pool_max_conns` (`CMA_STORE__POOL_MAX_CONNS`), the most database connections that one server's pool opens. It defaults to `24` and applies per server, so three servers at the default could open up to 72 pool connections between them. The value can be lowered, but not below `4`:

```yaml
store:
  pool_max_conns: 12
```

The setting applies only with `store.backend: postgres`. Like any integer setting, it is written as plain digits with no sign, leading zero, or underscore, and a change to the YAML settings file needs a restart.